A chemistry lab wants a Claude agent that installs analysis packages and crunches instrument exports. The researchers would rather not have it run on a bench computer, and they want its network reach kept small.

In the Anthropic Terraform provider (in beta), the `anthropic_beta_environment` resource defines where an agent's tools run: an isolated cloud container. It takes `name`, `description` and `config`, and as a Managed Agents resource it requires an organization with access to Claude Managed Agents.

```hcl
resource "anthropic_beta_environment" "lab" {
  name        = "lab-analysis"
  description = "Cloud sandbox for instrument data."

  config = {
    cloud = {
      networking = {
        limited = {
          allow_package_managers = true
        }
      }
    }
  }
}
```

Limited networking with `allow_package_managers = true` lets the container reach package registries and code hosts only. The limit also covers web search and web fetch, which return no search results or pages when no `allowed_hosts` are set.